**My understanding is that the Zoom Layers API's `drawImage()` has no direct support for Retina-sized images. Is that correct, and what's the workaround?**

That's correct: `drawImage()` does not directly support HiDPI image sizes. The Layers API reference in the Zoom plugin from Anthropic's knowledge-work-plugins repository handles HiDPI/Retina displays with four steps. First, draw to your canvas using the scaling ratio, `window.devicePixelRatio`. Second, divide that ratio out of the x and y coordinates you pass to `drawImage`. Third, keep the ratio for width and height. Finally, for full-screen images you may need to tile the screen. Note the asymmetry between position and size: the ratio comes out of the coordinates but stays in the dimensions.